`anthropic.__version__` holds the version of the `anthropic` Python SDK installed in an environment. A one-line command prints it:

```bash
python -c "import anthropic; print(anthropic.__version__)"
```

The check needs an available project environment. Before a 0.x to 1.x upgrade, it complements reading the requirement declared in the project's dependency manifests, and it shows whether 1.x is already installed.